1,100+ practices across 56 specialties were customers of Insight Health when Anthropic profiled the company in September 2026. Specialty medical practices receive faxes, referrals, prior-authorization requests, labs and medical records, and Insight Health's product reads those inbound patient documents. It pulls out clinical details, links each document to the right patient, and enters structured data in the electronic health record (EHR). This AI referral coordinator is called MagicDocs.